**PHP: our sandbox code never calls Claude. Do the restrictions concern us?**

*Managed Agents, PHP SDK, cloud sandbox with `limited` networking. The agent's scripts only process files.*

Not as described. The Claude API restrictions on limited sandboxes in Managed Agents (beta) apply when two things are both true. First, the allowed-hosts setting lets code in the sandbox reach `api.anthropic.com`. Second, that code calls the Claude API. Scripts that make no Claude API call don't meet the second condition.

To check the first condition, look for the spelling that your language uses:

| Language | Setting |
| --- | --- |
| Java, PHP | `allowedHosts` |
| C#, Go | `AllowedHosts` |
| Otherwise | `allowed_hosts` |

Revisit the question if a script later starts calling the Claude API while that host is reachable.